**Q: We gave each person their own gateway token through Entra extension attributes. Am I right that I shouldn't pick "Entire organization" when deploying the Claude Office add-in?**

Yes. The claude-for-msft-365-install setup wizard treats the Users screen in the Microsoft 365 Admin Center as a real decision. Extension attributes are per-user values, written with an `az rest PATCH` for each user. When those were written, assign the add-in to **Specific users/groups** matching exactly the users who were PATCHed. Everyone outside that set would open the add-in with no config. **Entire organization** is fine in the other case, where nothing varies per user and the per-user config step was skipped.